Code Review, Claude Code's pull request review feature, skips any `REVIEW.md` located in or below a subdirectory on its list of test, example, generated-code and third-party names. A listed name must match the whole subdirectory name, at any depth, and case is ignored. For example, `Tests` matches the listed name `tests`, while `integration-tests` does not match. Put checks for skipped subdirectories in the root `REVIEW.md`, or in a parent subdirectory's `REVIEW.md` that Code Review reads.